**Q: Tools for the content on a board in Zoom Whiteboard for Claude?**

There are three, and all of their names begin with `whiteboard_content_`:

```
whiteboard_content_get
whiteboard_content_save
whiteboard_content_delete
```

Zoom Whiteboard for Claude is the Claude marketplace plugin for creating and managing Zoom whiteboards from Claude, and these are the tools it lists for working with whiteboard content. As the names indicate, `whiteboard_content_get` gets content, `whiteboard_content_save` saves it and `whiteboard_content_delete` deletes it. They are listed separately from `get_a_whiteboard` and `delete_a_whiteboard`, whose names refer to a whiteboard itself and not to its content.